The connect token of a Claude Enterprise MCP tunnel has its expiry date displayed on the tunnel's page in claude.ai. This holds under all certificate options: setup token, your own CA (certificate authority), and your own server certificate. Replace the token before that date arrives, because requests through the tunnel fail once the tunnel stack's connect token has expired.